**Limiting a Claude Code subagent's wait on a per-model weekly limit**

With the retry watchdog (`CLAUDE_CODE_RETRY_WATCHDOG`) on, a subagent that reaches a per-model weekly limit like the Opus limit waits uncapped by default. Claude Code v2.1.336 or later accepts a millisecond cap in `CLAUDE_CODE_RETRY_WATCHDOG_MAX_SUBAGENT_MODEL_LIMIT_WAIT_MS`, which on Fable models extends to session and weekly limits. When the reset is further off than the cap, the request fails immediately. If usage credits have room or the API couldn't check them, it is retried and fails once the cap passes. Setting `CLAUDE_CODE_RETRY_WATCHDOG_MAX_USAGE_LIMIT_WAIT_MS` as well makes the smaller cap win.

```bash
export CLAUDE_CODE_RETRY_WATCHDOG=1
export CLAUDE_CODE_RETRY_WATCHDOG_MAX_SUBAGENT_MODEL_LIMIT_WAIT_MS=600000
```